**Optional and required prompt arguments**

Some inputs to an MCP prompt, the saved message that an MCP server offers, can be skipped, while others have to be given on every run. A meeting date belongs to the second group, because no date makes sense as a fallback. In the MCP Python SDK the function signature decides which is which. Written as `day: str` with nothing assigned, the argument must be supplied by the person. What allows people to omit an argument is a default value on the parameter.